**Everyone tells me ideas are cheap and you need an engineering team to get anywhere. Why does Anthropic say a good idea goes further now?**

Anthropic makes that claim in its guide "The Founder's Playbook: Building an AI-Native Startup," which states: "In 2026, a good idea gets founders further than ever." The reason it offers is agentic coding, where AI carries out the coding work. According to the Playbook, agentic coding compresses what used to take a team of engineers into work that a founder can ship themselves. As a case in point, the guide cites Y Combinator partner Jared Friedman, who says that today's YC startups build their codebases with AI-generated code.